If you edit the configuration of a Claude Managed Agents (beta) environment and an existing session shows no change, that is the expected result. Each existing session retains its original config, and only containers created afterward get the new settings. The edit itself uses the `POST` method on the environment's own path:

```
POST /v1/environments/{id}
```